**We'd rather not write a handler for Claude's thinking-block 400 yet. What do we owe ourselves in the meantime?**

Monitoring. A thinking block fails the Claude API's prefix check when content before it changed after Claude produced it. The handled approach sends the `thinking-binding-controls-2026-08-01` beta header and `thinking.block_binding.prefix_mismatch_behavior: "error"` on every request, so each failure becomes the "bound to a different conversation" 400 on every model; code then logs it and keeps the conversation going. If you leave `prefix_mismatch_behavior` unset, you lose that guarantee, and failing thinking can reach Claude. In that setup, watch production traffic for failing thinking that got through, and keep logging any 400 errors that do appear.